An IT administrator at a publishing house is about to roll out a Claude Desktop update. She never turned on any automatic mode, so she assumes editors will still confirm each change that Claude makes to mail and files.

That assumption can fail with the local Microsoft 365 connector. In Auto mode, a task can call write tools without a prompt in Claude Desktop 19.39161.1 or later, and a Code session can do so in 20.12914.0 or later. New Code sessions start in Auto mode by default, even if `autoModeEnabled` was never set.

Eleven tools are excepted: Claude still asks before each call to `outlook_delete_event`, `outlook_respond_to_event`, `outlook_set_vacation`, and the eight send tools, unless `toolPolicy` allows the tool. To keep the prompt for any other write tool, she sets it to `"ask"` in the entry's `toolPolicy`, and she does so before devices update.